Claude Motion produces animations that Claude writes as code. Because each animation exists as code, the user can go back and edit any word, number, or timing in it. Anthropic's Claude changelog summarizes the workflow on Team and Enterprise plans this way: "animate your charts, text, shapes, and images, then change any word, number, or timing."